**Decision guide: the Foundation Models Swift package or direct Messages API access?**

A team building for iOS 27, macOS 27, visionOS 27 or watchOS 27 (all in beta) can reach Claude through Claude for Foundation Models, the beta Swift package that conforms Claude to Apple's `LanguageModel` protocol. The package is not a general-purpose Messages API client, so check each planned feature against these questions first.

*Does the feature process requests as a batch job?* Batch processing is not offered through the package. Plan that work outside it.

*Does it depend on the Files API?* The package gives an app no way to use the Files API.

*Must it count tokens?* Token counting is also absent, so a screen that relies on it needs another route.

*Does it need a beta header on the request?* Beta headers are unavailable through the package, even though the package is itself a beta.

One rule explains all four answers. The package exposes the Messages API capabilities that Apple's Foundation Models provider protocol can express, and anything lacking a representation in that protocol is left out.

If every answer is no and the app wants conversations through `LanguageModelSession`, with streaming, `@Generable` structured output or tool calling, the package is a good candidate. Check also that the app can do without stop sequences and prompt caching controls, which are likewise unavailable. If any answer is yes, that part of the product needs direct access to the Claude API. Anthropic's Client SDKs give direct access to the Messages API in other languages.